`coverage.completenessCheckOutcome` tells a reader of a Claude Security plugin scan whether the completeness check ran. On a whole-repository scan, the workflow requires the inventory to account for every top-level directory as scanned or explicitly skipped. The field holds `"checked"` when the whole tree is accounted for, `"partial"` when some directories were neither scanned nor skipped (named in `coverage.unaccountedTopLevelDirs`), `"not-checkable"` when completeness could not be checked, and `"not-applicable"` for a diff, commit or scoped scan, or a low-effort run with no inventory.